`installed_plugins.json holds a record under "<id>" that this version of Claude Code cannot read` is a message about one plugin install record. The record is valid JSON and sits under a valid plugin id, but the running version of Claude Code can't parse its fields. The most likely cause is that a different version of Claude Code wrote it, perhaps a newer one. The record is not lost, because this version leaves `installed_plugins.json` unrewritten for as long as the record is there.